To keep ad blockers from breaking a web app that uses the Zoom Video SDK without a bundler, the developer can serve the SDK file from the app itself. One download saves it locally, and a script tag then loads it:

```bash
curl "https://source.zoom.us/videosdk/zoom-video-1.12.0.min.js" -o js/zoom-video-sdk.min.js
```

```html
<script src="js/zoom-video-sdk.min.js"></script>
```

Self-hosting is needed because ad blockers block `source.zoom.us`, according to the `build-zoom-video-sdk-app` skill in the partner-built Zoom plugin for Claude.